The head of digital banking sees many applicants quit an online form partway and wonders what live, on-screen guidance might change. The Zoom plugin's Form Completion Assistant use case (in anthropics/knowledge-work-plugins) states benefits for co-browsing form assistance, in which a support agent views the customer's form through the Zoom Cobrowse SDK while sensitive fields stay masked.

The use case claims four results:

- Abandonment, the share of forms left unfinished, falls from 35% to 8%.
- Completion time falls from 15 minutes to 8 minutes, which it gives as 47% time saved.
- Submission errors drop by 75%; its metrics list 3.2 errors per form without assistance and 0.8 with it.
- Customer satisfaction (CSAT) scores 4.7/5.

These numbers are the use case's own claims. It advises adopters to measure their results and iterate based on analytics.